**Small budget here. What's the cheapest experiment that tells me what a Claude model upgrade will do for my app?**

Run your eval on one cell: the highest new-generation tier that is plausible on cost, at low effort. This is the entry cell of the model × effort walk, and that one bounded probe reveals your workload's regime. A pass against your pre-registered quality floor matches the ordinary regime seen in a measured migration, where the search then moved down to cheaper tiers. A fail matches the frontier-hard regime, where more effort was needed to clear the floor. The regime decides whether upgrading works as a cost lever or a quality lever for you. If the score lands within run-to-run noise of the floor, repeat the run before acting on it.